Feature clients in the Zoom Video SDK for Web are objects for particular features, each obtained from the main client that `ZoomVideo.createClient()` returns. The partner-built Zoom plugin's architecture guide shows four getters: `getChatClient()` for chat, `getRecordingClient()` for recording, `getLiveTranscriptionClient()` for transcription and `getCommandClient()` for the command channel.

```javascript
const chatClient = client.getChatClient();
const recordingClient = client.getRecordingClient();
const transcriptionClient = client.getLiveTranscriptionClient();
const commandClient = client.getCommandClient();
```